**Using your own website as Cyber Verification Program evidence**

The Cyber Verification Program (CVP), Anthropic's program that gives verified security professionals fewer cyber safeguard interruptions on Claude models, accepts an applicant's own website as evidence for some items only. Two examples that work are a public trust center page listing the applicant's certificate and a page describing the applicant's testing services. In general, Anthropic asks CVP applicants for links that it can check independently, such as a public registry, certification directory, or issuer page.